**How do I point Claude Cowork at the research I already have?**

*We've got a folder of old market studies, some company data and our slide templates. How do I get Claude to use them for a market sizing?*

Download Claude Desktop and start a session in Cowork, which is a workspace in Claude. In the chat bar, select **Work in a folder**. That gives Cowork access to your existing research, company data or templates. If you only want to supply a few documents, the **+** button adds individual files. Sharing the material is worth the step, because the more context you provide, the more targeted Claude's analysis becomes.